# Anti-pattern: reading too much into Compliance API identifiers

Identifiers in the Compliance API, which serves claude.ai content to Claude Enterprise organizations, carry readable prefixes. Building logic on them leads to three mistakes.

## Validating project IDs against one prefix

```python
# Wrong: rejects valid projects
if not project_id.startswith("claude_proj_"):
    raise ValueError("not a project")
```

Classic projects have IDs beginning `claude_proj_`, while projects in the new projects experience, where Claude runs the work in remote sessions, begin with `chan_`. The chat, file and project endpoints that read a project by ID accept both forms, so pass the string through as an opaque value.

## Inferring the project kind from the prefix

```python
# Wrong
is_new = project_id.startswith("chan_")

# Right
is_new = project["is_coordinated"]
```

Both kinds of project come back in one list with identical fields. The field that tells them apart is `is_coordinated`: `true` marks the new projects experience and `false` marks a classic project.

Attachments have prefixes of their own. A `project_file` (an uploaded file) uses `claude_file_`, or `claude_proj_file_` in the new projects experience, and a `project_doc` (a plain-text document) uses `claude_proj_doc_`. Two of these strings also start with `claude_proj_`, so a prefix test for "classic project" would match them as well. The `type` field on each attachment states which shape it has.

## Treating a file ID as a lasting key

In the new projects experience, saving a file replaces its ID, and a request for the earlier ID gets a 404. Code that reads this 404 as proof of deletion will be wrong whenever the file was merely saved again. Fetch List project attachments once more to obtain the ID the file has now.